**`urlsplit` and `URL.parse` in a URL policy**

`urlsplit` (Python) and `URL.parse` (TypeScript) are the parsers in the example URL policy for Claude's beta browser toolset. A policy should parse a URL as the browser does, not locate the hostname with a plain string split. The example, which isn't production grade, first replaces `\` with `/`, since a browser reads a backslash as a slash in a web URL. In Python, a `ValueError` from `urlsplit` means the URL is refused. `with_scheme` is the URL after a missing scheme was added.

```python
try:
    parts = urlsplit(with_scheme.replace("\\", "/"))
except ValueError:
    return False
host = parts.hostname or ""
```